Ando is building its workplace messaging platform on Claude Managed Agents. It uses the product's built-in memory to capture how each organization interacts, instead of building memory infrastructure itself. Ando described the effect on its own work this way: "Memory lets us stop building memory infra and focus on the product itself."